An employee-benefits company has two Claude products: an internal sales-proposal writer and a tool that reads health claims. The architect plans one organization with two workspaces, safeguards on for the proposal writer and health data confined to the other.

That layout fails under Enterprise Frontier Safeguards (EFS), the beta offering on Claude Platform. EFS access involves a no-PHI record, Anthropic's record that an organization doesn't process protected health information (PHI). The record applies to the entire organization, so isolating PHI in a second workspace doesn't satisfy it. An organization carrying the record is also blocked from turning on HIPAA readiness. The architect needs two organizations: the proposal writer goes in the one that gets EFS, and the claims tool runs in one that doesn't.